**Python `url_policy`: return to allow, raise to refuse**

A Python `url_policy` for the beta browser toolset signals its decision in one of two ways. Returning nothing allows the URL. Raising `ToolError` refuses it: `navigate` doesn't run, and Claude reads the error's message. TypeScript policies throw the error instead. `MyBrowser` below is your `BetaAbstractBrowserToolset20260801` subclass, `backend` controls the browser, and `is_allowed` is a placeholder for your own rules.

```python
from anthropic.tools import ToolError
from anthropic.tools.browser import BetaURLContext

def is_allowed(url: str) -> bool:
    return url.lower() == "about:blank"  # placeholder rule

def url_policy(context: BetaURLContext, url: str) -> None:
    if not is_allowed(url):
        raise ToolError(f"blocked: {url} is not on an allowed host")

browser = MyBrowser(backend, url_policy=url_policy)
```